A five-person startup selling expense software rents its login system from a hosted identity platform. Its CTO, Hannah, has heard from a large customer who wants every employee connected to the startup's Claude connector without clicking through a consent screen. She needs to know whether the vendor can handle that.

The customer is asking for Enterprise Managed Auth, available on Claude Team and Enterprise plans. Claude sends the authorization server a signed JWT, the identity assertion, and receives an access token. Since the hosted platform is her authorization server, Hannah confirms three things with it:

1. It supports the JWT bearer grant (RFC 7523).
2. It runs every identity assertion validation check.
3. It can trust an issuer URL that doesn't belong to the customer's identity provider.

The third point matters for Claude-issued assertions, whose issuer URL has the form `https://identity.anthropic.com/issuers/<issuer-id>`.